The Kepler plugin for Claude, which connects a Kepler account for sourced financial analysis and model building, provides nine tools. Its marketplace listing names them in alphabetical order:

```
cancel_run
continue_research
continue_waiting
get_run_result
get_workbook_data
is_run_done
list_recent_runs
lookup_company
run_financial_research
```

The listing gives these tool names alongside its description of citation-backed answers on public company financials.